**Q: We already use structured outputs with Claude. Our schema has a single field where Claude writes whatever answer it likes. Since it follows a schema, our output is limited and we're non-promptable, right?**

That design doesn't do it. A field in a structured outputs schema that accepts open text isn't counted as a limit when deciding whether a Claude offering is non-promptable. The schema wraps the answer, but the customer still reads free text.

Structured outputs work as a guardrail when Claude returns values that your code looks up, for instance product IDs, and the product shows your own data. If you really need sentences, take the other route: restrict Claude to your own content and verify every reply against it with citations before display.